**Joining while the Zoom RTMS SDK is still cleaning up**

A join attempt can fail in the Zoom RTMS SDK simply because the previous session has not finished its cleanup. Waiting and trying again is the remedy recommended by the RTMS troubleshooting guide in the partner-built Zoom plugin: wrap the call in `try`/`catch` and schedule a second attempt, 2000 milliseconds later in the guide's example.

```javascript
setTimeout(() => {
  client.join(payload);
}, 2000);
```

The example decides whether to retry by testing `error.message?.includes('Invalid status')`, since this condition surfaces as the "Invalid status" error.